**Q: Is `attested_by` a name, an email, or something else? And is `read:compliance_user_data` enough to see it?**

It's a user ID. In the Compliance API's Security posture results endpoint, `attested_by` identifies the person who attested, meaning the person who recorded the organization's standing on a control. It appears only where the endpoint returns it, and it covers attestations made before you had access.

`read:compliance_user_data` alone isn't enough. The key needs it together with `read:compliance_org_data`, or it needs `read:org_audit`. The user ID is personal data, and your copies outlive the person's membership, so tell the people who attest before you collect it.